The marketing director at a furniture maker is eager to start using Cowork, and Owen is tempted to turn it on now and restrict it to her team later in the week.

In role-based permissions setup on a Claude Enterprise plan, that switch comes later. Features should be enabled at the organization level only after roles, groups, and member migration are complete. With custom role capabilities already in place, there is no window in which unauthorized members could access the feature.

Owen therefore creates his custom roles, creates groups and assigns them to roles, and migrates members to the "Custom" role. Then, for each feature he wants to control per group, he opens its settings page, for example Organization settings > Cowork, and enables it for the organization. This step requires the Owner role; a custom role with Identity & Access set to Manage isn't enough for it.